**30-day data retention on Claude Opus 5.6**

The 30-day data retention requirement applies to Claude Opus 5.6 unless the organization is eligible to use the model with zero data retention (ZDR). Claude Opus 5.5 has no such requirement. A request that doesn't meet it returns a 400 error on the Claude API. On Claude Models on Google Cloud (Google managed), the request returns a 403 error until data sharing is turned on. Organizations that use Legacy ZDR or a cloud platform should check whether they need to turn on retention before switching.